**If the client never hears how the browser step went, how does the MCP server know whether to give back the real result?**

The server checks when the original request is retried. In URL mode elicitation under the Model Context Protocol (MCP) specification version 2026-07-28, the user completes an interaction at an external URL, out of band. The server can send a `requestState` value along with its `InputRequiredResult`, the response signalling that input is needed, and the client echoes that value on the retry.

From the echoed `requestState`, or from its own stored state, the server determines whether the out-of-band interaction has completed. It then does one of two things: it returns the final result of the original request, or it responds with another `InputRequiredResult`.